Elena leads a product launch, and on Monday her team's Slack channel will be opened to an outside PR agency. Claude has worked in that channel for weeks, and she asks her admin whether anything needs a look first.

It does. Sharing makes it a Slack Connect channel, and with Claude Tag the channel's instructions, its notes, and the connectors and repositories Claude has there should be treated as available to the other company. Before sharing a channel where Claude is already on, or turning Claude on in one that's already shared, the admin should:

1. Open the channel's page under **Claude's access > Channels**.
2. Check its bundles, which supply connectors and repositories.
3. Remove the channel from any bundle that shouldn't be used there.
4. Check the channel's memory files as well.